A security-minded tech lead, Hana, has written a custom agent in Claude Code that reviews pull requests. Her prompt begs it not to use certain tools and reminds it to follow the team's review skill, but she would rather declare those things in the agent's definition than rely on prose.

Three additions to Claude Code address this. Version 2.0.30 (October 30, 2025) added a `disallowedTools` field to custom agent definitions for explicit tool blocking, so the tools she wants kept away from the reviewer belong there. Version 2.0.43 (November 18, 2025) added a `permissionMode` field for custom agents, which lets her set the reviewer's permission mode. The same 2.0.43 release added a skills frontmatter field that declares skills to auto-load for subagents, so the review skill can be named in the definition's frontmatter. Using all three takes Claude Code 2.0.43 or later.